The skill-creator skill, part of Anthropic's claude-plugins-official GitHub repository, helps Claude build and test other skills. In Step 2 of its eval workflow, it tells Claude not to sit idle while the test runs are in progress. Claude is to draft quantitative assertions, which are checks that a run's output passes or fails, for each test case and then explain them to the user. When `evals/evals.json` already contains assertions, Claude reviews those and describes what each one checks.